**Upload new version**

**Upload new version** adds a version to a plugin or skill that a Claude Team or Enterprise organization uploaded. It sits in the item's menu in **Organization settings**, where an Owner selects it. That menu also holds the delete option, which removes the item. Both actions are for items the organization uploaded.